**Q: Concrete examples of "end customer" traffic for Claude API user profiles?**

Here are two. The first is a support chatbot that your app's users talk to: those users are end customers, even if they never see the name Claude. The second is API access that you resell to developers, such as through a gateway: the developers are the end customers.

In both cases your customers use Claude through your product or platform, and their requests arrive under your organization. User profiles address that situation by letting Anthropic tell each end customer's traffic apart from your own usage and from other end customers' traffic. Use by your own company alone doesn't call for them.